Lucía, a site reliability engineer, adds a test to Anthropic's Ruby SDK that changes an environment variable and stubs HTTP calls. She worries it will collide with other test classes running at the same time.

The anthropic-sdk-ruby `CLAUDE.md` explains that `test_helper.rb` turns on `parallelize_me!` and `prove_it!`. Every test must therefore assert something, and classes run in parallel unless they opt out. Hand-written classes touching `ENV`, WebMock or other process state do opt out:

```ruby
extend Minitest::Serial
include WebMock::API
```

Such classes call `enable!` in `before_all`, `disable!` in `after_all` and `reset!` in `teardown`. Any `ENV` value that a test changes gets restored. Lucía may notice a few classes using `i_suck_and_my_tests_are_order_dependent!`, but the guide calls those debt, not precedent, so she doesn't copy them.